For a TRES Finance rollup rule to be attributed to AI in the audit trail, its creation request must carry `createdBy: "AI"`, and Claude is told to set that value every time. To keep a rule open-ended, the request drops `startDate` and `endDate`; those dates appear only when the user wants the rule bounded. Optional filters that nobody set are left out of the `rule` object entirely, never passed as `null`. These instructions come from tres-rollup-rules, the TRES Finance plugin skill for Claude Code that proposes rules merging repetitive sub-transactions into one entry per interval.